A penetration tester wants to give a talk about a vulnerability she reported in Anthropic's Claude for Financial Advisors plugin. Before accepting a speaking date, she needs to know when she may describe the flaw in public.

The security policy in the anthropics/claude-for-financial-advisors repository follows coordinated disclosure, in which the reporter holds off on publishing for a set time. Anthropic asks reporters to refrain from public disclosure until a fix has been released or 90 days have passed from the initial report, whichever comes first. If a fix ships earlier, her wait ends at that release. If none has been released, it ends 90 days after her initial report. For its part, Anthropic says it will publish a security advisory on GitHub after a fix is available. The same policy notes that fixes to this repository are best effort and not guaranteed.